**Choosing the endpoint before creating a workspace on Claude Platform on AWS**

If your services will call Claude Platform on AWS through `us-west-2`, send the request that creates their workspace to the `us-west-2` endpoint. The endpoint you call sets the new workspace's AWS region, and endpoints in other regions cannot access it. Since the Claude Console totals usage, quotas, cost, files, batches, and Skills per workspace, this one-region binding also yields figures broken down by region. The behavior is known as workspace scoping.